# Near-miss review: the error we almost cleared the wrong way

This is a sample review from a team splitting end-customer traffic on the Claude API into a workspace with zero data retention (ZDR) for eligible customers and one with 30-day retention for the rest.

**What happened.** An engineer sent a request through the eligible customers' workspace to a model that our terms cover and got a `404`. An hour earlier, a request through the same workspace had succeeded, so the engineer proposed turning on 30-day retention there to make the error go away.

**Why the two results agreed.** They came from different tests:

- The earlier one checked routing. It used a model that doesn't require data retention, the right choice while access is off, and compared the `anthropic-workspace-id` response header with the workspace's ID.
- The later one checked access. Until ZDR access is on, it is expected to fail with a `404` or with the `400` error for model-specific data retention requirements.

**Why the proposal was rejected.** The eligible workspace must not have 30-day retention, and a wrong retention setting raises no error, so nothing would have alerted us. A persistent error goes to the Anthropic account team.

**What we verified.** An organization admin opened the Data retention page of the Claude Console (platform.claude.com/data-controls/retention) and selected each workspace from the dropdown menu at the top, which the page may or may not show. The ineligible workspace had standard (30-day) retention and the eligible one didn't. Had the eligible one shown it, we would have contacted the account team.

**Customer messaging.** We said nothing about ZDR. That waits until access is on, eligibility is recorded, the user profile is marked, and traffic has moved, with marking done between access and the move.